**Running `doctor` when a Claude Enterprise MCP tunnel client never connects**

The tunnel client in an MCP tunnel install includes a `doctor` command that runs connection checks. Run it when the client never connects, then fix whichever check fails. For a research preview tunnel in claude.ai, this procedure applies only from release 3.0.0.

On Helm, choose a pod that isn't Ready and put its name in place of `<pod>`. The pod's status should be `Running`. Any other status means you have a stalled rollout to correct instead.

```bash
kubectl -n mcp-tunnel exec <pod> -c tunnel-client -- \
  /tunnel-client doctor --config /etc/tunnel-client/config/tunnel-client-config.yaml
```

The command assumes the install name `mcp-tunnel`, so an install with another name uses its own.

On Docker Compose, run the equivalent from the install's deployment directory. The config path differs from the Helm one:

```bash
docker compose exec tunnel-client /tunnel-client doctor --config /etc/tunnel-client/config.yaml
```

If that container isn't running, read the error from `docker compose logs tunnel-client` instead.

The failing check tells you where to look:

- **DNS or TCP:** compare your firewall rules with the outbound connections that the stack makes.
- **TLS:** where a forward proxy intercepts TLS, apply the fix for `certificate signed by unknown authority`. Without such a proxy, check the firewall.
- **`local proxy`:** find the error in the proxy's logs. On Docker Compose, also confirm that `config/tunnel-client.yaml` sets `proxy.url` to `http://mcp-proxy:8080`.

A clean result does not rule out every cause. `doctor` passes when the tunnel is at capacity, and it also passes when the log shows `exceeds limit 100`, so check both when every test succeeds and the client still isn't connected.